**Q: My understanding is that the agent has to write Canopy's AWS infrastructure code itself instead of receiving it ready-made. Correct?**

Correct. The Canopy build plan in Anthropic's archived riv2025-long-horizon-coding-agent-demo repository says the agent MUST write an AWS CDK TypeScript stack as part of the generated code.

The required resources are a single-table DynamoDB table with global secondary indexes (GSIs), a Node.js 20 Lambda function bundled with esbuild, an API Gateway HTTP API with CORS configured for the frontend origin, an S3 bucket for static assets, a CloudFront distribution with SPA routing, and least-privilege IAM roles.

Four stack outputs (CfnOutput) are listed: ApiUrl for the API Gateway endpoint URL, FrontendBucketName for the S3 bucket, DistributionId for the CloudFront distribution ID, and DistributionDomain for the CloudFront domain name.